A pull request for a chess-coaching app replaces a hack. Whenever a player switched to beginner mode, the old code rewrote the top-level `system` field and lost the prompt cache. The new code, calling Claude Haiku 5.5 on the Claude API, appends a mid-conversation system message to `messages`:

```json
{"role": "system", "content": "The player switched to beginner mode. Explain each move simply."}
```

This fits because the cached prefix stays the same and the text is still applied as a system instruction. The pull request template has a line for the data handling status of each newly adopted feature. The accurate entry is that mid-conversation system messages are eligible for zero data retention (ZDR), with restrictions that apply to Covered Models. The qualifier belongs in the entry, since writing only "eligible" would drop the exception.